A ski resort's lift-ticket app is getting a Claude-powered assistant, and the lead developer has two separate jobs on her board. For the first, Claude needs a brief explanation of the Claude API while it helps write code. For the second, an LLM-driven internal tool needs an index of the Claude Platform documentation. She assumed one file would cover both.

Claude Platform offers two resources for AI ingestion, meaning material prepared for a model to read, and they are different kinds of thing.

The API primer for Claude ingestion is a guide. It is concise, covers the API, and is meant for ingestion by Claude: https://platform.claude.com/docs/en/claude_api_primer.

The llms.txt file is an index. It indexes the documentation and is optimized for LLMs: https://platform.claude.com/llms.txt.

Her first job calls for the primer, and her second calls for llms.txt.